A client arrives with an eviction notice and also mentions being undocumented: what should a clinic student do? Both issues belong in the intake notes, and depending on what the clinic handles, the immigration question may call for a referral or a flag to the professor. This question and answer are the example that Anthropic's legal-clinic plugin uses to show Claude how to test a student's understanding with questions instead of lecturing. They appear in the plugin's ramp onboarding skill in the anthropics/claude-for-legal repository.